# Worked example: days of cover and aging POs in StockPilot

The `weekly-report` skill in the StockPilot workshop materials (anthropics/cwc-workshops) defines two calculations for an inventory agent's weekly report. The items and figures below are invented for illustration; the rules are the skill's.

**Days of cover.** The formula is `on_hand / avg_daily_sales`, and average daily sales come from the last 14 days of `/mnt/user/data/sales_history.csv`. Suppose item A sold 70 units in those 14 days, an average of 5 a day. With 30 on hand, it has 6 days of cover. Item B averaged 2 a day and has 20 on hand, which gives 10 days.

**Ranking low stock.** If both items are below their reorder point, both are candidates for the Low Stock table, whose columns are SKU, On hand, Reorder pt, Days cover and Action. Rows run from the lowest `days_cover` upward, so A precedes B. Only the top 15 by urgency are listed.

**Forecast risk.** The rule reads "SKUs where promo_next_month=1 or is_seasonal=1 and on_hand < 14d cover." The flags come from `/mnt/user/data/products.csv`. If B has `is_seasonal=1`, its 10 days are under 14, so it gets one line stating the SKU, the reason and the recommended action.

**Aging purchase orders.** This check runs for the weekly report only. An open PO placed 12 days ago with a supplier whose `lead_time_days` is 9 has exceeded its lead time by 3 days. It is listed as aging, with the supplier and the 3 days overdue, so that ops can follow up. An order placed exactly 9 days ago with that supplier is not listed, because elapsed time must be greater than the lead time.